**`BetaComplianceSettingsStateParam`**

`BetaComplianceSettingsStateParam`, listed under the heading Beta Compliance Settings State Param, is a type in the Claude API's beta Compliance Settings that takes one of two object shapes. One is `BetaComplianceSettingsStateEnabledParam`, whose `type` is `"enabled"`. The other is `BetaComplianceSettingsStateDisabledParam`, whose `type` is `"disabled"`. The API reference defines it as follows:

```
BetaComplianceSettingsStateParam =
  BetaComplianceSettingsStateEnabledParam or BetaComplianceSettingsStateDisabledParam
```